**Memo: what changes if our agents move to Microsoft Foundry (hosted on Azure)**

To: platform team
Re: three agents that depend on interleaved thinking

All three agents choose their next step from what a tool returned, so they rely on interleaved thinking, which is Claude's reasoning between tool calls. Here is how each one fares on Azure-hosted Foundry.

**Ticket router, Claude Sonnet 4.6, Messages API.** This model is not listed for the feature on Azure hosting, although it is available on Microsoft Foundry (hosted on Anthropic) and Claude Models on Google Cloud (Google managed). Claude Sonnet 5, 5.5 and 5.6 are available on all three, so any of them is a candidate.

**Report builder, Claude Opus 4.5, Messages API.** Anthropic-hosted Foundry and the Google-managed platform support it in beta, only with the deprecated extended thinking and the beta. Azure hosting has no entry for Claude Opus 4.5, so this agent needs a different model.

**Dependency updater, Managed Agents.** Neither Foundry option lists Managed Agents for interleaved thinking, and neither does the Google-managed platform. All three list the Messages API alone, so we would rebuild this agent on it.

**Models to choose from.** Azure hosting lists eight models. Claude Opus 4.8, 5 and 5.5, Claude Sonnet 5, 5.5 and 5.6, and Claude Haiku 5.5 are Available. Claude Haiku 4.5 is the only beta entry, and it carries the same extended thinking condition as Claude Opus 4.5.